The ToolUniverse integration, which gives Claude a library of 600+ vetted scientific tools, is available as a desktop extension in the Claude Desktop App. It depends on Claude's ability to use local connectors via a desktop extension. An individual user sets it up by installing the extension from inside the Claude Desktop App.